**Q: If I use Remote Control to continue a Claude Code session from another device, is my code now running in Anthropic's cloud?**

No. A Claude Code Remote Control session follows the same data flow as local Claude Code, because all execution happens on your own machine. The commands and file edits stay where you started them.

One thing differs from a plain local session. While Remote Control is connected, the session transcript is also stored on Anthropic servers, and that stored copy is what keeps the conversation in sync across your devices. So the work is local, but a copy of the conversation record sits with Anthropic during the connection.